**Decision guide: does the Kiwi.com connector cover a given flight search?**

A traveler who wants to look for flights from inside Claude can check a planned search against the Claude marketplace listing for Kiwi.com. That listing presents a connector, an add-on that supplies Claude with tools, and states that it brings flight search directly into Claude. The questions below follow what the listing says.

**Which product is the traveler using?** The Kiwi.com connector works with Claude and with Claude Desktop, so a person on either one can use it.

**Is there a return flight?** Either answer fits. Someone flying out with no return needs a one-way search, someone coming back needs a round-trip search, and the connector supports both.

**Are the dates settled?** They do not have to be, because flexible dates are among the supported options.

**How many people are flying?** A group is covered, since the connector accepts searches for multiple passengers.

**Does the cabin matter?** No class is excluded, as the listing states support for all cabin classes.

As an example, consider two colleagues who use Claude Desktop, want to fly out and back, have not fixed their departure day and prefer a particular cabin. Each of their needs matches a listed feature: round-trip search, multiple passengers, flexible dates and cabin class coverage.

**What does adding it provide?** The marketplace page offers an "Add to Claude" link and names two tools for the Kiwi.com connector. One is `search-flight`, and the other is `feedback-to-devs`.